The sandbox's network prompt in Claude Code, which asks whether sandboxed commands may reach a site, changed in version 2.1.349 on December 16, 2026. After the change, a command to a site you hadn't allowed failed at once, and a card asked about the site after the turn. Pressing `Ctrl+X O` allowed the site for the current session, and pressing `Ctrl+X Y` allowed it always. Claude then retried.